A developer at an events company is adding features to an app that runs in Zoom webinars. One request is rejected for lack of rights, a second does nothing without any message, and a third, which starts a rendering view, fails.

The Zoom plugin's troubleshooting guide for the Zoom Apps SDK, in Anthropic's knowledge-work-plugins repository, traces all three to missing grants.

The error code `PERMISSION_DENIED` means a capability or scope is missing. Capabilities are listed in the app's `config()` call, and scopes are set in the Zoom Marketplace. The guide says to add the missing item in both places.

An API call that fails silently points to a missing OAuth scope, which he adds in Marketplace > Scopes tab.

When `runRenderingContext` fails, a capability is missing, and `'runRenderingContext'` must be added to the `config()` capabilities.